Amara, a facilities manager, has Claude run two jobs automatically. One uses nothing on her machine, and the other reads a maintenance log saved on her laptop, which she usually shuts down at night. Her company is moving to unified Claude, the Claude Enterprise experience that joins chat and Cowork, and she wonders whether the jobs will survive.

These jobs are scheduled tasks, and most scheduled tasks keep running with no changes after the move. The exception covers her second job: a scheduled task that uses files or tools on the user's computer needs that computer on and the Claude desktop app open. Amara should leave the laptop running with the app open at the time the task is due.

Unified Claude isn't yet available to organizations using zero data retention for Claude Code, the HIPAA-ready configuration, or customer-managed encryption keys.